**Claude Agent SDK**

The Claude Agent SDK offers Claude Code as a library for building production AI agents. A developer who uses it gets three things that also power Claude Code itself: the tools, the agent loop, and the context management. All three are programmable from Python and from TypeScript, the two languages in which the SDK is available. An agent here is an application that plans its own steps and calls tools to finish a task.